**From a scheduling command to a confirmed Zoom meeting in four steps**

Turning `/bot schedule a team standup tomorrow at 10am for 30 minutes` into a meeting takes four steps and two skills. First, a webhook delivers the command to `zoom-team-chat`. Second, a large language model parses it as a "create_meeting" intent. Third, the meeting is created by `zoom-rest-api`. Fourth, a confirmation with buttons goes out through `zoom-team-chat`. The Zoom plugin in Anthropic's knowledge-work-plugins repository gives this chain in its Team Chat bot use case as the example "Create Meeting from Chat".